**What exactly should the proxy rule do for Claude for Government tenant restrictions? I want to get the order right.**

It takes two actions, on every request to your Claude for Government domains:

1. **Remove** any `Anthropic-Allowed-Tenant-Ids` header that the client sent.
2. **Set** one `Anthropic-Allowed-Tenant-Ids` header containing your allowlist, the comma-separated IDs of the tenants you permit.

Both steps are required, and the removal has to come first. Otherwise a client's own value can reach the server next to yours, which either bypasses the restriction or makes that client's requests fail. Most secure web gateways offer a "set" or "overwrite" action that performs both at once.